Handing off a multistep workflow across MCPs, and trusting a model to finish it without every step being hardcoded, is what convinced the automotive AI company Impel to choose a model for multi-step engineering and product work. Chief of Staff Benjy Kest compared the experience to "learning how to work effectively with a coworker." Impel picked Claude Opus, and the version Kest named as the tipping point, in Anthropic's case study, was Opus 4.5, which he said felt like the first truly agentic model Impel had used.